One-way alerts and OTP codes (one-time passwords) are what traditional telephony APIs were built for, according to one connector listing in the Claude marketplace. That listing presents its own product as designed instead for back-and-forth exchange, in which an agent takes in an incoming text thread or a live call, makes sense of it and answers in context the way a person would. The product making this claim is AgentPhone.